**Field staff dropped from a server on slow connections**

A construction company's site managers use Claude Desktop on patchy mobile networks and sometimes lose their sign-in to an internal managed MCP server. Arjun, who runs the authorization server, rotates refresh tokens: each refresh issues a new token and invalidates the old one immediately.

That immediate cutoff is the risk. Claude Desktop refreshes tokens in the background, and without a grace period, a refresh request that gets no reply in time can end the user's sign-in.

For Claude Desktop, an authorization server that rotates refresh tokens should keep accepting the previous refresh token for a grace period of at least 30 seconds. Arjun keeps rotation on and sets the server to honor the prior token for 30 seconds or more after it issues a replacement.